**Q: I run our month-end close and half the job is tracking who's waiting on what. Does the Finance plugin in Claude Cowork have anything for that?**

Use the `/close-management` skill. It is part of the Finance plugin for Claude Cowork and manages the month-end close process with task sequencing, dependencies and status tracking. Those three pieces address your problem: the order tasks run in, which tasks depend on others, and where each one stands. It has a different job from the plugin's `/journal-entry` skill, which prepares the entries themselves with debits, credits and supporting documentation. If your admin manages plugins, Finance may not be available to you yet.